**Plugin activity types that stand in for `claude_skill_*` types**

The Compliance API activity feed (`GET /v1/compliance/activities`) has eight plugin types that are recorded in place of skill types when a skill works as a plugin: `claude_plugin_created`, `claude_plugin_deleted`, `claude_plugin_enabled`, `claude_plugin_disabled`, `claude_plugin_version_created`, `claude_plugin_served_version_updated`, `claude_plugin_security_scan_completed` and `claude_plugin_security_scan_override_updated`. Each takes over from the `claude_skill_*` type with the same ending. One mapping breaks that pattern: replacing such a skill is logged as `claude_plugin_version_created` rather than `claude_skill_replaced`.